**Q: 4D Framework in the Claude Academy builders course: what are the four Ds?**

Delegation, Description, Discernment and Diligence. Claude Academy's "AI Fluency for builders" course presents them as four interconnected competencies that shape every AI collaboration in the course.

The framework anchors every lesson, so you will keep meeting these four terms as you go. The first lesson, "Welcome to AI Fluency for builders", previews the 4D Framework in its introductory video, and the lesson after it introduces the framework and its four competencies.